Evals, or programmatic evaluations, are Anthropic's suggested response when an agent's performance varies as features are added. Its September 29, 2025 article "Building agents with the Claude Agent SDK" advises developers in that situation to build a representative test set for these evaluations and to base the set on customer usage.